A customer support supervisor at a travel agency wants @Claude to keep replies in her team's Slack channel short. The company has already written standing guidance for everyone, and she worries that adding her own text will wipe it out. It will not. The config-guide skill in Anthropic's claude-tag-troubleshoot plugin says that @Claude's custom instructions are concatenated in the order org → workspace → channel. Her channel has a channel agent scope, an overlay that applies to exactly one channel, and its instructions are appended after those of its parents, the workspace agent scope and the org-level agent. They never replace them. She can write only her addition about brevity, without copying the company guidance into it, because the organization's text comes first, then any workspace text, and then hers.